Who should read the response body, your code or the SDK? That question separates the two ways to get the raw `fetch()` `Response` from the `APIPromise` that most Anthropic TypeScript SDK methods return. For your own parsing or streaming logic, where you want control as soon as a successful response's headers are in, use `.asResponse()`. For parsed data alongside the raw object, use `.withResponse()`. An error status produces a thrown `APIError` in both cases.

```typescript
const { data: message, response: raw } = await client.messages
  .create({
    max_tokens: 1024,
    messages: [{ role: "user", content: "Hello, Claude" }],
    model: "claude-opus-5-6"
  })
  .withResponse();
```